Once real customers can type into a chatbot, someone may misuse it, someone may ask about matters outside its scope, and a reply may turn out inappropriate. Anthropic, whose sample support agent uses `claude-opus-5-6`, says that Claude has inherent resilience to situations like these and still considers it important to prevent them at deployment, particularly in customer service. The extra measures that a developer layers on top of that resilience are known as input and output guardrails.